**Allowed egress hosts and `sandbox.enabled` for hook-approved Bash commands**

**Allowed egress hosts** turns on the Claude Code sandbox when an admin lists hosts in it with no `*` entry. The computer's managed settings are the other way to turn it on. `sandbox.enabled` in the Enterprise Admin Console's Claude Code JSON does not turn it on. This matters for Bash commands that a console hook approves, which otherwise run unsandboxed. Even with the sandbox on by either route, such a command runs outside it on native Windows, where the sandbox can't start, or when the developer excludes the command from the sandbox.